To get a second opinion, a podcast-hosting platform's Claude Haiku 4.5 coding agent was instructed to write a recap of its work and pass it along as an argument. The developer wonders how to phrase the instruction so no recap is needed.

The advisor tool (beta, header `advisor-tool-2026-03-01`) handles the hand-off. The executor, here Haiku, calls `advisor()` with no parameters, and its history goes to the stronger advisor model automatically. The tool definition in Python:

```python
tools = [
    {
        "type": "advisor_20260301",
        "name": "advisor",
        "model": "claude-opus-5-6",
    }
]
```

Anthropic's alternative system prompt for Haiku on predominantly coding or write-task workloads explains this to the executor in its opening lines:

```text
Consult a stronger reviewer who sees your full conversation transcript.

No parameters. When you call advisor(), your entire history (task, every tool call and result) is automatically forwarded. The advisor sees exactly what you've done.
```

The recap instruction can be deleted.